A laundry pickup service has a Go server and its own chat screen. Its developer likes the Python chatbot in Anthropic's customer support agent guide but cannot tell which parts are worth rewriting, and finds no Go version of the interface code.

The piece to carry over is the `ChatBot` class, which can be ported to any language. It encapsulates the interactions with the Anthropic SDK through two main methods: one calls the API to generate a message (`generate_message` in Python), and one processes each incoming user input (`process_user_input`).

The interface in `app.py` appears in Python only for a simple reason: it is built on Streamlit, and Streamlit is a Python framework. For the laundry service, the existing chat screen takes over that role, passing each customer message to the ported class and displaying the text it returns.